**Three poller flags, explained**

*A code sample for Claude Managed Agents self-hosted sandboxes sets `drain=True`, `block_ms=None` and `auto_stop=False` on the Python work poller after a webhook. I don't like copying flags blindly. Turning off `auto_stop` looks like it would leave work items running forever.*

It won't, and each flag on `client.beta.environments.work.poller()` has a specific job in a webhook-triggered drain:

- `drain=True` makes the poller stop once the work queue is empty.
- `block_ms=None` makes polling non-blocking.
- `auto_stop=False` turns off the stop signal that the poller would otherwise post after its iterator exits.

That last one is safe because you pass each claimed item to `handle_item()`, and `handle_item()` force-stops the work item itself. The stop is already covered, so the poller doesn't need to send it.